`PLATFORM` is one of three shell variables to set before building images for self-hosted Claude Managed Agents on Kubernetes, and it holds the architecture of your nodes. `REGISTRY` names a registry that the cluster can pull from. `TAG` is the release's version, which follows the `v` in the name of the release archive, and both Helm charts expect images carrying it as their tag.

```bash
REGISTRY=us-docker.pkg.dev/my-project/cma
TAG=1.2.3
PLATFORM=linux/amd64
```

Replace these sample values with your own.